The Anthropic Software Directory Policy protects three of Claude's controls from listed Software, a term that includes MCP servers, Skill folders, plugins, and apps. Those controls are Claude's safety guardrails, its system instructions, and its sandbox environments. Software must not evade any of them, and it must not enable users to circumvent them. A separate safety and security rule in the policy prohibits Software from infringing the intellectual property rights of others.